# Capturing a simulated device's screen in Claude Code Desktop

Screenshots and screen recordings of an app running in Claude Code Desktop's iOS Simulator pane end up on the user's Desktop. There are two ways to make them in this macOS public beta feature: click the capture buttons in the pane, or use the keyboard. For a still image, the shortcut is **Cmd+S**; for a recording of the screen, it is **Cmd+R**.